**Do I end up with anything usable after the Claude Academy scientists' course?**

*I've done plenty of online training that left me with nothing but notes. Does AI Fluency for Scientists produce something I can keep using?*

It does. Learners in AI Fluency for Scientists (beta) build three things. One is a workspace in which Claude already knows your research, so you no longer have to explain it each time. Another is an agent that looks for new papers in your field and gives you a report every week. The last is a benchmark made of five tasks, which shows whether a newly released model is better at your own work.